# Category Placeholders in Anthropic's Operations Plugin

The Operations plugin lives in Anthropic's `knowledge-work-plugins` repository on GitHub. It is a business operations plugin designed primarily for Cowork, Anthropic's agentic desktop application, and it also works in Claude Code. Its commands work standalone with details that the user supplies, and the user can also connect outside tools through MCP servers, the connectors that link those tools to the plugin.

Plugin files refer to these tools by a placeholder of the form `~~category`. The placeholder stands for whatever tool the user connects in that category. Service management is the standard illustration: `~~ITSM` might mean ServiceNow, Zendesk, or any other service management tool that has an MCP server.

The plugin's `CONNECTORS.md` calls this design tool-agnostic. Workflows are described in terms of categories, such as ITSM, project tracker and knowledge base, rather than specific products. A file named `.mcp.json` pre-configures particular MCP servers, but those servers are not the only ones allowed, because any MCP server in the category works.

Eight categories are defined for the Operations plugin, each with its own placeholder:

- Calendar is `~~calendar`.
- Chat is `~~chat`.
- Email is `~~email`.
- ITSM is `~~ITSM`.
- Knowledge base is `~~knowledge base`.
- Project tracker is `~~project tracker`.
- Procurement is `~~procurement`.
- Office suite is `~~office suite`.

The ITSM category shows how included servers and alternatives sit side by side. ServiceNow is the server that the plugin includes for `~~ITSM`. Zendesk, Freshservice and Jira Service Management are named as other options, so a workflow that mentions `~~ITSM` applies to a team on any of them once that tool's MCP server is connected.